**Saving context when returning results to a Managed Agents session**

Oversized results use up context and bury the details Claude is looking for. When your application answers a custom tool call in Claude Managed Agents (beta), trim the output to the fields required for Claude's next decision. For identifiers, choose stable and meaningful ones, for example a slug or a UUID, over an opaque internal reference. These two habits make up the practice of designing tool responses around high-signal information only.